After a GitHub reorganization at a tide-chart app maker, a developer writes a one-off migration that loops over every team's Claude setup and rewrites which repositories Claude can use from Slack. He expects the loop to finish the whole job with no manual follow-up.

Each setup is a Claude Tag Bundle, identified by a `capp_` ID, which can give Claude access to GitHub repositories wherever it is attached in Slack. The Claude Tag API, in beta and limited to Claude Enterprise organizations, can read and replace a Bundle's write access list and read-only list. It doesn't cover every Bundle, however. Some Bundles change only in claude.ai, and the API can't change them.

The migration therefore has two parts. The script updates the Bundles that the API can change, and someone edits the remaining ones by hand in claude.ai.